**Q: Right now my batch of document uploads finds out it's too big only when the Claude API rejects it. I'm new here. Is trial and error really the way?**

No. The token counting API estimates token usage before you send messages to Claude, which helps you stay within the context window, the total text a model can reference, including its own response. Compare the estimate with your model's window size (up to 1M tokens, depending on the model) and trim or split the documents if needed.

Checking ahead helps with two outcomes. Input that alone exceeds the window gets a 400 `invalid_request_error` ("prompt is too long") on every model. On Claude 4.5 models and newer, generation that reaches the limit stops with `stop_reason: "model_context_window_exceeded"`, so leave room for the output as well.